Teams that build Claude's content blocks from stream events themselves have one more case to test after they enable token estimates with the Claude API's `thinking-token-count-2026-05-13` beta header. A `thinking_delta` event bearing an estimate may belong to a block that has no text field at all. The assembler must allow for that event without trying to extend text that doesn't exist. The block type involved is `redacted_thinking`, which the API can return when part of the reasoning is redacted for safety.